# How to send `iss` from an authorization server that supports MCP

These steps follow SEP-2468, "Recommend Issuer (iss) Parameter in MCP Auth Responses", a Standards Track proposal for the Model Context Protocol (MCP) created on 2026-03-25. The `iss` parameter, defined in RFC 9207, tells a client which authorization server issued a response.

1. **Check the current rules.** SEP-2468 is Final and frozen as a historical record. Later protocol changes are absent from it, and the current MCP specification and its changelog are authoritative.

2. **Add `iss` to authorization responses.** Error responses count as well as successful ones. For servers this is a SHOULD.

3. **Advertise support.** A server that sends `iss` MUST declare it in its authorization server metadata:

```json
{ "authorization_response_iss_parameter_supported": true }
```

4. **Use the right value.** The parameter MUST be identical to the issuer identifier that metadata discovery advertises. It MUST also be an `https` URL with no query and no fragment (RFC 8414 Section 2).

Suppose the advertised issuer is `https://auth.example.com`:

| `iss` value | Result |
| - | - |
| `https://auth.example.com` | Valid |
| `http://auth.example.com` | Wrong scheme |
| `https://auth.example.com?tenant=a` | Contains a query |
| `https://auth.example.com#a` | Contains a fragment |
| `https://auth.example.com/` | Not an exact match |

Sending `iss` is only a SHOULD because some authorization servers do not emit the parameter. Clients face the stricter rule: they MUST validate `iss` whenever it is provided, so an incorrect value gets the response rejected. The proposal states that future SEPs and releases may raise the server requirement to a MUST.